**Back from a week away, and the work says it ended**

Before a holiday, Olumide, a backend engineer, powered off his workstation while Claude Code was midway through a database migration in a background session. A week later he runs `claude agents` to open agent view, the research-preview list of background sessions, and the row shows as stopped with `ended while the background service was off`.

That status applies after a shutdown to a running session that wasn't waiting on input and last made progress more than 48 hours ago. Within 48 hours it would show as failed.

He has three ways to resume the saved conversation. He can press `Enter` on the row, then `Enter` again when the footer offers to `resume this session`. He can reply to the session. Or he can use the shell with the session's ID:

```bash
claude attach <id>
```